The scheduled job at a language-learning app has run cleanly all morning and stored nothing. Its author can't tell whether it is broken or simply has nothing to fetch. The job reads Security posture activities (`org_security_control_attestation_updated`) from Anthropic's Compliance API Activity Feed.

An empty `data` array is a valid response, since the feed stays empty for these activities until an attestation is made or changed. The test therefore begins with a person. Confirm that the organization has these activities, then have someone attest to a security control, meaning record a statement about one recommended setting or practice. Run the read loop, with its 4-hour look-back window, until it stores the new activity.

A single attempt may come back empty, because these activities can become queryable later than the feed's usual 1-minute indexing lag. Once the activity is stored, run the loop again; it should not store that activity twice.